**Q: Quick rundown of Claude Cowork's main features?**

Anthropic's Claude Cowork product guide lists six key capabilities. Local file access lets Cowork read and write files on your machine directly. Sub-agents break large tasks into pieces that run in parallel. Real deliverables are outputs such as Excel files with working formulas, PowerPoint decks and formatted documents. Long-running work means that Cowork stays on a task for as long as it takes while you keep the app open. Scheduled tasks are saved once and then run on demand or on a cadence. Projects group related tasks into a workspace whose files, context, instructions and memory persist across sessions.